**Sprint retrospective: what we learned by measuring tokens properly**

*Where we started.* Our service added up the token counts in each Claude API response and treated the sum as our full usage picture. We wanted precise counts and usage patterns for the whole Claude Console organization without relying solely on response token counting, which is one purpose of the legacy Usage and Cost API.

*What slowed us down.* The first attempt to call `/v1/organizations/usage_report/messages` used the application's workspace key. Keys scoped to a single workspace don't work with this API. We switched to a service account key scoped to the organization. Such a key has the permissions of its service account, just as an organization-scoped personal key has those of its user.

*What the data is for now.* We monitor product performance and check whether each system change improved it. We also study prompt caching and our heaviest prompts to use our allocated rate limit capacity efficiently.

*Open item: alerting.* The API supports setting up alerts, but we may adopt a partner integration rather than write more code. Candidates:

- Grafana Cloud is agentless and arrives with dashboards and alerts out of the box.
- Datadog offers LLM Observability with automatic tracing and monitoring.
- Honeycomb works through OpenTelemetry and provides advanced querying and visualization.

*Open item: attribution.* The project managers asked which tickets drive spend. Tempo attributes usage and cost to Jira work items, so we will evaluate it for them.

*Constraint on new code.* Any new integration that we write goes on the beta Usage and Cost Analytics API.